**Q: A colleague sent me the "Building with Advanced Agent Capabilities for Claude on Vertex AI" workshop. I'm assuming it's just about hooking tools up to Claude, which I've already done plenty of times. Is that all it covers?**

No, tools are one of three topics. This on-demand technical workshop, listed among Anthropic's webinars on claude.com, names three capabilities that it says unlock advanced AI agents. The first is multi-layered memory architectures, which persist and learn across sessions. The second is advanced reasoning patterns, which enable multi-step planning and self-correction. Custom tool integrations for Claude on Vertex AI are the third. Someone who already knows tool integration would still find memory design and reasoning patterns on the agenda.